Choosing the Messages API gives a developer more control than either of the other two Claude build paths, the Claude Agent SDK and Claude Managed Agents. That control comes with obligations. The developer writes the agent loop, runs their own tools, and runs their own infrastructure. By comparison, the Claude Agent SDK provides the loop and tool execution, and Claude Managed Agents has Anthropic host them along with the runtime.